After her IT group finishes putting Claude into Excel and PowerPoint, a head of research asks a fair question. Did the installer also bring the valuation and pitch workflows she saw in Anthropic's finance repository?

The installer is a different piece. In anthropics/financial-services (Claude for Financial Services), the claude-for-msft-365-install plugin is separate from the agents and the vertical plugins. Agents are named end-to-end workflows such as Pitch Agent or Model Builder, and vertical plugins are bundles of skills, slash commands and data connectors.

The install plugin is the on-ramp: it gets the Claude Microsoft 365 add-in deployed in a firm's tenant. Once that is done, the repository's agents and skills are what runs inside the add-in. Her IT group's work got the add-in deployed; the valuation and pitch workflows she saw belong to the agents and skills.